**Q: Standalone Claude Console organization here, no parent. Beyond calling the model, is the Admin API all we get for administration?**

There is more than the Admin API. For a Claude Console organization, the kind used for building with the Claude API, the work is spread over these APIs:

- The **Admin API** manages members, workspaces and Developer API keys.
- The **Usage and Cost Analytics API** reports token usage and cost.
- The **Compliance API** reads activity records. Reading chats and files through it applies in Claude Enterprise.

Get a credential before calling any of them. Console Admin API keys manage the whole organization, and only admins create them. For activity records, order matters: a Console Admin API key created after the Compliance API is turned on is the one that can read them.